**Q: New here. I expected a negative line item or a "discount" amount after redeeming fallback credit on the Claude API. What should I be looking at instead?**

Look at the cache counters in the retry's `usage`. Fallback credit, the Claude Platform beta (`fallback-credit-2026-07-01`) for retrying a refused request on another model without paying to cache the conversation twice, shows up as tokens moved from one field to another:

- `cache_creation_input_tokens` is lower.
- `cache_read_input_tokens` is higher by the same number.

If the credit covers 20,000 tokens, for instance, the first field drops by 20,000 and the second rises by 20,000. The saving comes from those tokens being billed at the fallback model's cache read price instead of its write price. The amount moved can be zero even on a redeemed token.